A developer maintaining a study-flashcard generator builds all requests from one shared template, and that template includes `fallbacks`. She adds her own retry for refusals, attaching the token that the refusal returned so that cached input is credited. The Claude API rejects the retry with a 400 `invalid_request_error`:

```text
fallback_credit_token: cannot be combined with `fallbacks`
```

The token is part of fallback credit, a Claude Platform beta enabled with the header `fallback-credit-2026-07-01`. A retry that carries this token can't also set `fallbacks`, and here the shared template put both in one request.

Removing `fallbacks` from the retry fixes the error. In her code, that means the retry path deletes `fallbacks` from the templated request before it adds the token and sends.